`beta_tool` is imported from the `anthropic` package, next to the `Anthropic` client, and is applied to a function as `@beta_tool`. It is one of the Anthropic Python SDK's helpers for tool use, which is also called function calling. The decorator draws on two parts of the function, its signature and its docstring, to generate the tool schema.

```python
import json
from anthropic import Anthropic, beta_tool

client = Anthropic()


@beta_tool
def get_weather(location: str) -> str:
    """Get the weather for a given location.

    Args:
        location: The city and state, for example, San Francisco, CA
    Returns:
        A JSON-encoded string with the location, temperature, and weather condition.
    """
    return json.dumps(
        {"location": location, "temperature": "68°F", "condition": "Sunny"}
    )
```